**What do I actually get if I add the BigID plugin to Claude?**

You get two kinds of things: the official BigID MCP connector and a set of skills. The plugin's listing on the Claude marketplace, at claude.com/marketplace/plugins/bigid, describes those skills as "optimized" and says they are there "to help explore, manage, and action your data." The connector is the component that connects to BigID, while each skill covers a particular task, such as building an access graph, triaging security cases or producing a compliance evidence report. The listing offers an "Add to Claude" button for adding the plugin.